On or off, and under which approval rule: those two settings can be chosen for all built-in tools of a Claude Managed Agents agent at once, or for a single tool. They are the boolean `enabled` and the object `permission_policy`. The all-tools location is `default_config`, and the single-tool location is an entry in the `configs` array. You may skip either level or both, since the toolset needs only its type. The bare form below enables all eight tools, web tools included.

```json
{ "type": "agent_toolset_20260401" }
```